# Connector Permission Levels in Claude Enterprise Custom Roles

On Enterprise plans, a custom role decides which connectors, and which tools on them, its members can use. The settings are on the role's Connectors tab under Organization settings > Roles, and they take effect for members whose role is set to "Custom."

Every connector that the organization has added gets a row with four choices:

| Level | Effect |
|---|---|
| Always allow | All tools are available, and members can set their own approval to "Always allow." |
| Needs approval | All tools are available, and members confirm each call. |
| Blocked | Members with the role don't see the connector. |
| Custom | Each tool is set individually. |

The first three levels cover every tool on the connector. Custom expands the connector into one row per tool, and each row takes "Always allow," "Needs approval," or "Blocked." A role can therefore reach only part of a connector, such as Jira's `search_issues` tool alone.

Above the individual rows sits **All connectors**. It works one level higher: the level chosen there becomes the baseline for every connector, including those added later. Admins set the role's default in that row and then override particular connectors.

Grants add up across roles. When a member holds several roles, the most permissive grant applies, so "Blocked" in one role does nothing for someone whose other role grants the connector. To make such overlaps visible, a connector row shows a warning whenever other roles grant that connector at a different level, and the warning names those roles and links to them. All role grants narrow within the organization-wide tool policy and can't widen past it.